**Issuer, expiry, scope, audience: the MCP server's four checks**

Issuer, expiry, scope, and audience are what an MCP server checks, by verifying or introspecting the token, before it acts on a request from a self-hosted Claude Managed Agents deployment. A missing or invalid token gets `401`, and a missing scope gets `403`. Those answers belong before a tool starts. Afterward, any failure is reported as a tool error; otherwise the deployment can send the request again and the tool runs twice.